**Our MCP tunnel is managed by Argo CD. Do I set `setup.force=true` like the Helm folks do when fixing the domain?**

No, leave `setup.force` out. When you correct the domain or ID of a Claude Enterprise MCP tunnel with a setup-issued server certificate, Argo CD replaces the `helm upgrade` command that uses `--set setup.force=true`. Remove the stored domain, then immediately start a full sync with no `setup.force`.

Speed matters because new pods can't start until setup passes. Earlier in the procedure, before editing the value, you should have turned off automated sync, recorded `setup.skip`, and set it to `false`. If setup fails, correct the error and sync again. For a research preview tunnel in claude.ai, this applies only on release 3.0.0 or later.